**Troubleshooting: a Claude Enterprise member lacks Claude Code access**

**Situation.** A member of your Claude Enterprise organization needs Claude Code but doesn't have access to it.

**Check 1: the seat type.** Claude Code access depends on the seat, and the seats depend on the organization's pricing model. Go to Organization settings > Members in the Claude Enterprise admin console, which is where administrators enable Claude Code for users, and compare the member's seat with this table:

| Pricing model | Seat type | Includes Claude Code |
|---|---|---|
| Seat-based (legacy) | Standard | No |
| Seat-based (legacy) | Premium | Yes |
| Usage-based | Chat | No |
| Usage-based | Chat + Code | Yes |
| Usage-based | Claude Enterprise | Yes |

On a legacy seat-based plan, a member with a Standard seat must be assigned a Premium seat. On a usage-based plan, a member with a Chat seat needs one of the two types that include Claude Code.

**Check 2: who can make the fix.** On legacy seat-based plans, Admins and above can change a member's seat type. Buying more seats is narrower: only Owners and Primary Owners can do it. An Admin who finds that more seats are needed has to take the purchase to one of them.

**Check 3: installation and login.** The member installs Claude Code before connecting it to the enterprise account. On macOS, Linux or WSL, the command is:

```bash
curl -fsSL https://claude.ai/install.sh | bash
```

The member then types `claude` in the terminal, chooses "Claude account with subscription" as the login method, and authenticates through Enterprise single sign-on (SSO) with corporate credentials. Successful authentication links the seat subscription to Claude Code automatically.